The privilege-log-review skill belongs to the litigation-legal plugin in Anthropic's claude-for-legal GitHub repository. It carries out a first-pass review of a privilege log, the list of documents a party withholds as privileged. The skill makes the obvious privilege calls and flags the hard ones for attorney review, and it does not make close calls itself. It is invoked as `/privilege-log-review`, with a log file or a document set as the argument:

```
name: privilege-log-review
argument-hint: "[log file, or document set]"
```